Hundreds of customer reviews need tagging for a hotel chain's analytics tool, and each piece of work calls the chain's own property lookup. The developer's client was written to wait until the session pauses for input and only then answer whatever is pending.

The agent uses dynamic workflows in Claude Managed Agents (beta), where a workflow run handles work made of many pieces. A run's threads cross-post their tool calls to the primary thread, as subagents do, so the calls show up on the session stream. The client should answer each one as its event arrives, without waiting for a `requires_action` idle.

For the lookup, that means sending `user.custom_tool_result` with the call's `custom_tool_use_id`. A call paused for approval gets `user.tool_confirmation` with `tool_use_id`. The server routes by those IDs, so the reply carries no `session_thread_id`.